**Lab: send an outcome and find it on the event stream**

*Platform: Claude Managed Agents (beta). Language: Python SDK.*

**Goal.** See what the server adds to an outcome, which is a task that the harness iterates on, grades against a rubric and revises.

**Setup.** You need a created session in `session` and a Markdown rubric uploaded with `client.files.upload(...)`, its result stored in `rubric`. Set no headers yourself: every `client.beta.sessions.*` call gets `managed-agents-2026-04-01` from the SDK, and outcomes have no header of their own.

**Step 1.** Send the event.

```python
client.beta.sessions.events.send(
    session_id=session.id,
    events=[{
        "type": "user.define_outcome",
        "description": "Build a DCF model for Costco in .xlsx",
        "rubric": {"type": "file", "file_id": rubric.id},
        "max_iterations": 5,
    }],
)
```

**Step 2.** Read the session's events with `sessions.events.stream` or `sessions.events.list` and locate the echoed `user.define_outcome`. Record the two values that you did not send: `outcome_id` and `processed_at`. Both come from the server.

**Step 3.** Let the run continue and note how it ends. The loop stops when the spreadsheet satisfies the rubric, when it reaches the cap of 5 iterations set above, or when it is interrupted.

**Write-up questions**

1. Which part of your event identifies the rubric? (The `file_id`, taken from `rubric.id`.)
2. Could your client have chosen `outcome_id`? (No. It is not among the fields that you send, and the server assigns it.)
3. What made the agent start working? (Receiving the outcome event.)